# Decision guide: resume the session or start fresh?

A scheduled job built on the Claude Agent SDK (Python) handles its session in one of three ways. It can start fresh every time, start fresh with the last run's findings supplied as input, or resume the previous session with `ClaudeAgentOptions(resume=...)`, which loads the earlier findings and everything the agent read. The choice depends on how much of the previous pass the job needs.

**Does each unit of work stand alone?** Start a fresh session per invocation. A CI reviewer that gates pull requests belongs here, since old opinions and carried context must not steer the verdict on the current change.

**Does the job need only what the last run reported?** Start a fresh session and feed in the prior findings. A TODO-debt tracker that reports which of last week's items remain open fits this shape. The finding ids in the last reply hold everything the comparison requires, the code is judged anew every cycle, and there is no saved session that could go stale or go missing between cycles.

**Does the job compare against everything the last pass saw?** Resume. Consider a nightly dependency audit that flags only the packages added or changed since the previous pass. It checks against the full inventory the reviewer read, and most of that inventory never appeared in the reply. Passing it forward yourself would mean serializing all the reviewer observed, which is exactly the work that resuming saves.

| The job needs from the last pass | Session choice | Example |
|---|---|---|
| Nothing | Fresh | Pull request gate |
| The reported findings | Fresh, findings fed in | TODO-debt tracker |
| Everything observed | Resumed | Dependency audit |